The baseline run of a Claude-powered meeting summarizer contains a cluster of zeros. The developer opens one and finds no summary at all: the runner crashed while loading the input. She wonders how many other zeros share that cause.

Every zero-scoring baseline case needs triage, and a sample is not enough. Each one is classified as either a harness error, where the eval machinery failed, or a grader verdict, where the grader judged the output and gave it zero. The evidence is in the per-case error field or the errors sidecar, wherever her runner records failures. Harness-error cases are excluded from the scored denominator before round 1 of hill-climbing, the loop of editing and re-running the eval. With 50 cases and 4 harness errors, she scores over 46.